**Q: When a buyer counters on price, how does the quote-build skill in Claude for Manufacturing get to the new number? Does it go back into the CAD model?**

It does not go back into CAD. The skill tells Claude to re-derive the affected lines from the stored operation record, which is kept with the quote for this purpose, and not to patch the total. If the price dropped while the scope stayed the same, Claude is to say plainly that margin moved.

One case is handled differently. A new drawing revision does not count as a counter at all, so it leaves the negotiation loop and goes back to step 7 of the plugin's `rfq-to-quote` skill. A counter that concerns price only never reopens CAD.